The `web-fetch` subagent, which reads web pages for Claude in Claude Code, leaves visible signs when it fetches a page. In the terminal, the permission prompt's title is `Fetch · from the web-fetch agent`, and the line that starts with `Received` shows only a size, such as `Received 87 bytes`. In VS Code, the fetch appears as an **Agent** row. In the Desktop app or at claude.ai/code, it appears as a row that opens a subagent pane.